**Q: Our production service is having an outage and I've got a change ready to commit. A teammate says PagerDuty's risk plugin will warn me if my change touches the broken part. Is that true?**

Yes. Run `/risk-score` from the PagerDuty Pre-Commit Risk Score plugin before you commit changes to a production service. The plugin checks whether that service has active P1/P2 incidents in PagerDuty, and it warns you if your changes touch code related to the ongoing incident. PagerDuty describes the purpose as helping you avoid making things worse during an outage. The check covers your pre-commit diff, so run it while the changes are still uncommitted.